For a holiday lookbook, a jewelry boutique's developer plans to skip asking the photographer for masters. The shots were already attached to claude.ai chats for caption writing, so a script could fetch them and send them to print.

The script can fetch the pictures, but they may not be the masters. Download file content, part of the Compliance API for Claude Enterprise organizations, streams the content that claude.ai stored for a file. For an image, that can be a processed copy rather than the bytes the user uploaded. The `size_bytes` and `md5` fields describe the stored content too, so a matching checksum confirms the stored copy arrived intact and says nothing about whether it equals the upload.

These downloads suit a contact sheet showing which pieces were discussed. Print files should come from the photographer. The call needs a Compliance Access Key with `read:compliance_user_data`.